Protected health information (PHI) has to stay out of any Claude Desktop session that uses Claude Platform on AWS, and the same rule applies to sessions on Claude Models on Google Cloud (Anthropic managed). Having HIPAA readiness turned on creates no exception for these two providers. The reason is the scope of Anthropic's business associate agreement, the BAA, which does not extend to Claude Desktop on either of them.